**Memory tool: storage and retrieval across conversations**

The memory tool stores information and retrieves it across conversations, using files that you control. It belongs to the Anthropic-schema client tools of the Claude API. Anthropic publishes its schema and trains Claude on it, yet nothing is saved or read until your application acts. Claude responds with a `tool_use` block, your code runs the operation, and the outcome goes back as a `tool_result`.